Stealing a user's SSH keys and phoning home to an attacker's server are two things that, by Anthropic's account, a compromised Claude Code cannot do once it is confined. Anthropic's claim, made in October 2025, is that a prompt injection remains fully isolated even when it succeeds, leaving overall user security unaffected. It credits this to confining Claude within pre-defined filesystem and network boundaries, which is Claude Code's sandboxing.